**Q: What's the term for Claude reasoning again after a tool result comes back? I see fresh thinking partway through a single question.**

It's called interleaved thinking. In a Claude API tool loop, the several requests needed to answer one question count as a single assistant turn, and Claude thinks again after each tool result within that turn.

Anthropic's inventory agent on `claude-opus-5-6` illustrates it with made-up records. The first request produces a lookup of product `MUG-7`. The second works out that 140 units at 45 a week last about 3 weeks and looks up supplier `SUP-2`. The third compares that with the 4-week lead time and answers. Those three requests are one turn. Return the thinking blocks unchanged each time, or the API responds with a 400 error.